A freelance illustrator gets paid by many clients through PayPal. At month end she wants to know what each client actually paid, what PayPal kept, and which payment belongs to whom.

The month-end-prep skill in Anthropic's Small Business plugin describes the data involved. According to its settlements reference, the PayPal connector returns a Transaction History or Settlement report. The key fields include:

- `transaction_info.transaction_id`, the PayPal transaction ID
- `transaction_info.transaction_initiation_date`, when the transaction occurred
- `transaction_info.transaction_amount.value`, the gross amount, where a positive value means money in
- `transaction_info.fee_amount.value`, the PayPal fee, shown as a negative number
- `payer_info.email_address`, the customer's email

For the illustrator, the gross amount shows what a client sent and the fee field shows what PayPal took. The reference calls the email field useful for matching, which helps her tie each payment to a client.